**Q: My Claude Code hook passes about 15,000 characters of project rules in `additionalContext`. I assumed Claude gets all of it, or at least opens the overflow. Does it?**

Don't count on either. `additionalContext`, the hook field that passes text into Claude's context, is capped at 10,000 characters, as are `systemMessage`, `initialUserMessage`, and plain stdout. When a string exceeds the cap, Claude Code saves the output to a file in the session directory. It then replaces the output with the file path and a preview of up to the first 2,000 characters. `PreCompact` stdout is the exception to this handling.

Claude Code doesn't ask Claude to read the saved file. Going over therefore delivers a preview of 2,000 characters at most, not the first 10,000. Trim any rules Claude must always see until they fit within the cap.